A retail chain's IT lead is retiring the internal service that delivered company plugins to Claude Desktop. She has drafted a helpdesk notice asking every store manager to uninstall those plugins by hand, since she assumes they will linger on the laptops.

The notice is not needed in a third-party (3P) deployment on Claude Desktop v1.32885.1 (2026-08-18) or later. That release changed organization plugin delivery: when the organization plugins endpoint is removed from the configuration, the plugins that it had installed are removed from members' devices. A removed plugin marketplace already behaved this way, and the endpoint was brought in line with it.

She deletes the endpoint from the configuration and the cleanup follows. The same behavior calls for care, because taking the endpoint out also removes any of its plugins that store managers still rely on.